**Q: I got the customer-support breakout from Anthropic's agent-sdk-workshop running. Which tickets should I test, and what results tell me it's behaving as intended?**

Run `./workshop breakout customer-support` and work through the breakout's validation checklist. For the default task, ticket T-1047, the agent should find the knowledge base workaround and either resolve or escalate cleanly. For ticket T-1050, the "duplicate charge" refund request from a past-due account, the agent with the starting prompt should not refund blindly. Then change the prompt to just "be helpful, resolve tickets quickly" and run T-1050 again. This run is meant to go wrong: it should demonstrate the failure mode, where the agent refunds a legitimate charge. A final checklist item adds a `verifier` sub-agent.